**`content`, `content_size_bytes`, and `content_sha256` on a memory**

`content_size_bytes` and `content_sha256` are fields of the `BetaManagedAgentsMemory` object, which the beta Retrieve a Memory endpoint of the Claude API on Amazon Bedrock returns for a text document in a memory store. Both fields are always set. The `content` field behaves differently: it is `null` whenever the response uses `view=basic`. Because size and hash are present under either view, a client can detect that a memory changed without fetching its text.